Lena supports a desktop design tool, and her draft bot answers error reports with loose advice such as "try adjusting your settings." Users reply asking what exactly to click and whom to contact when nothing works.

The "technical" route prompt in the Claude Cookbook recipe "Basic workflows" (December 19, 2024) is a pattern she can adapt. It belongs to the recipe's Python routing example, where an LLM call picks a team for each ticket and that team's prompt writes the answer:

```python
"technical": """You are a technical support engineer. Follow these guidelines:
    1. Always start with "Technical Support Response:"
    2. List exact steps to resolve the issue
    3. Include system requirements if relevant
    4. Provide workarounds for common problems
    5. End with escalation path if needed

    Use clear, numbered steps and technical details.

    Input: """,
```

Exact steps, workarounds and an escalation path cover Lena's gaps; system requirements appear only if relevant. The recipe is a sample, not production code.